**Our QA group has 25 people. Can they all try our "sign in with Claude" flow before we publish it?**

Not all of them, because testing was capped at 10 test users. Signing in with Claude launched in beta on December 16, 2026. It let users sign up or sign in with their Claude account from your connector, app, or website.

The path had three steps. You created the sign-in app in the Claude Console, with no need to request access. You tested it with up to 10 test users. Then you published it for review. Choose 10 of your 25 testers for the stage before publishing.